**Swapped `claude-button` for `claude-button-dark` and lost the layout. What did I miss?**

You replaced the class when you needed to add one. On the sign-in and Linked billing buttons of Claude Platform OAuth (beta, so it can change and might not suit production use), `claude-button-dark` goes beside `claude-button` on the same element:

```html
<a class="claude-button claude-button-dark" href="/claude/billing/link">
  <!-- logo SVG -->
  Link your Claude organization
</a>
```

The dark class's rule does only one job: it overrides four CSS variables, `--claude-button-fill`, `--claude-button-fill-hover`, `--claude-button-text` and `--claude-button-border`. Padding, gap, corner radius, font and the rules that apply those variables all come from `.claude-button`, so the element needs both classes.